Telling model behavior apart from a harness issue is quicker when a product and a team's coding tool both run on Anthropic models, by one startup's account. Since its app builder also relies on those models, the team can examine a product behavior locally through Claude Code, and this greatly improved its triage cycles. The account is from Mukund, describing Emergent in "The Claude Code guide for startups" of August 20, 2026.